Hosting the Claude Managed Agents server yourself does not keep conversations inside your network. Each time the server calls a model, it sends the prompts, tool inputs, and tool results gathered so far. Pointing the server at Microsoft Foundry ends its direct connection to Anthropic, although the model is still operated by Anthropic and the calls are still processed by Anthropic. The service that receives these calls is called the inference provider, and it is the Claude API unless you configure another.